**Human spot-check**

A human spot-check is an eval method in which a person grades a small curated subset of a Claude app's outputs by hand. It fits outputs for which even a rubric is hard to write, such as whether a legal brief demonstrates sound reasoning. In those cases a handful of human-graded examples may be worth more than a hundred model-graded ones. The tradeoff is that it limits how often the eval can run.